# Before and After: Tracing One Session Update

This trace shows what a single Python SDK call does to a Claude Managed Agents session (beta, header `managed-agents-2026-04-01`). The session is `idle` and has no open workflow run, so the update is accepted. It inherited from its agent the toolset `agent_toolset_20260401` and an MCP server named `wiki` with a matching `mcp_toolset` entry.

```python
client.beta.sessions.update(
    session.id,
    agent={
        "mcp_servers": [
            {"type": "url", "name": "linear", "url": "https://mcp.linear.app/sse"}
        ],
        "tools": [
            {"type": "agent_toolset_20260401"},
            {"type": "mcp_toolset", "mcp_server_name": "linear"},
        ],
    },
)
```

| Item | Before | After |
| --- | --- | --- |
| Session `mcp_servers` | `wiki` | `linear` |
| Session `tools` | agent toolset, `wiki` toolset | agent toolset, `linear` toolset |
| Session `model`, `system`, `skills` | as created | as created |
| Underlying agent | has `wiki` | has `wiki` |

The first two rows show full replacement. `wiki` vanished from the session because neither array mentioned it. To end up with both servers, `GET` the session, add the Linear entries to the existing arrays, and `POST` them back whole.

Row three holds for any session update: only `tools` and `mcp_servers` are changeable after creation. The last row reflects the session-local scope, under which the agent receives nothing and no new version is needed.

Had a workflow run been open, running or paused, the call would have returned a 400 error despite the `idle` status.